A developer maintaining a manufacturing maintenance assistant wants agents to stop launching scripted background jobs. Out of habit, he opens `.env` to look for a flag.

That is the wrong place. On self-hosted Claude Managed Agents, these jobs come from dynamic workflows, a beta feature in which an agent writes a script that starts many agents. The switch belongs in the YAML settings file:

```yaml
workflows:
  enabled: false
```

He adds it and applies the change. Workflow runs that are already open aren't stopped by this. They continue until they finish or he ends each one with the `end-run` form of the `cma-server sched` command.

Before switching, he should have owners of `multiagent_20261001` agents turn workflows off in those agents, because sessions can't start with an agent that still has them.